**What fields belong in the refresh call for a linked customer?**

*My OAuth helper adds `scope` by habit and loads the client JWT once at startup.*

Change both behaviors for Claude Platform Linked billing (beta). A refresh request must not carry a `scope` parameter. The client assertion, the JWT that authenticates your app to auth.claude.com, has to be read again from its file for every refresh. In this Python body, `client_assertion()` does that read each time it's called, and `tokens` holds the stored tokens:

```python
def client_assertion() -> str:
    return Path(os.environ["CLIENT_ASSERTION_FILE"]).read_text().strip()

request = {
    "grant_type": "refresh_token",
    "refresh_token": tokens.refresh_token,
    "client_id": CLIENT_ID,
    "client_assertion_type": "urn:ietf:params:oauth:client-assertion-type:jwt-bearer",
    "client_assertion": client_assertion(),
}
```

Post it to `https://auth.claude.com/v1/oauth/token`.